Suppose the author of a Claude Code plugin writes `true` for a metadata field in `plugin.json`, the plugin's manifest, while the marketplace that lists the plugin writes `false` for the same field in its entry. If that field is `defaultEnabled`, Claude Code goes with the marketplace's `false`, because the entry takes precedence over the manifest for it. Changing `strict`, the entry field that controls whether the entry may add components to a plugin with its own manifest, makes no difference: the result is identical under `strict: true` and `strict: false`.